Halfway through creating five resources for a wedding-planning app, the deploy job failed. Some resources already existed on the Claude API, but the repository showed no trace of them, because the step that saves their IDs was skipped once the job went red.

The job uses `ant apply`, the `ant` CLI command (version 1.30.0 or later) that creates and updates Claude API resources from files. It keeps resource IDs in a lockfile, `claude-lock.json`, and a partial apply still records what it created. CI should therefore commit the updated lockfile to the default branch at the end of the job, whether the apply step succeeded or failed partway.

In GitHub Actions, mark the commit step with `if: always()`:

```yaml
- name: Apply
  run: ant apply --yes .
- name: Commit the lockfile
  if: always()
  run: |
    git diff --quiet claude-lock.json && exit 0
    git config user.name "github-actions[bot]"
    git config user.email "github-actions[bot]@users.noreply.github.com"
    git commit -am "Update claude-lock.json [skip ci]"
    git pull --rebase
    git push
```